The learner workbook in Claude Academy's AI Fluency for pK-12 Train the Trainer kit makes the workshop something that participants actively do. It has four parts: a warm-up reflection, the core 4D activities, a delegation matrix, and a commitment to close. The name 4D refers to the 4D Framework, through which the trainer leads their colleagues.